**Q: Tried to work out how to create user profiles at my Foundry resource's endpoint and got nowhere. Am I missing a setting?**

No setting will turn it on. The user profile endpoints, `/v1/user_profiles`, aren't supported for Claude in Microsoft Foundry, whether the deployment is hosted on Azure or on Anthropic. Create your profiles on the Claude API instead.

You'll meet a similar limit if you want to offer Signing in with Claude. Foundry doesn't support that feature either, and the app for it has to be created in an organization on the first-party Claude API, meaning Anthropic's own API rather than your Foundry resource.